**Once or every morning: two rhythms for a Slack summary**

Whether a summary of Slack conversation arrives one time or each morning is decided by the wording of your message to @Claude. In both cases the output is a summary of what people said in the channel or thread. This is how the catch-up prompts of Claude Tag behave: the content type stays fixed, and the prompt chooses between a single recap and a recurring one.